Order matters when configuring an identity provider for Linked billing, a beta Claude Platform feature. The developer saves the OAuth app's settings on the **Client authentication** tab first, and the tab then reveals the value that the back end's client assertions (JWTs proving a request comes from the app) have to carry, unchanged, in `aud`. The Claude Console labels it **Expected audience**.